**I'm new to the Claude API. Where do I put my document and the user's question, and how do I get Claude to quote the document?**

A message you send to Claude is a list of blocks, and each piece goes in its own kind of block. The user's question belongs in a text block, which carries plain text. The material Claude should answer from, such as a returns policy, belongs in a document block, which carries a document like a PDF or plain text.

To get quotes, turn on citations by adding this field to the document block (Python shown):

```python
"citations": {"enabled": True}
```

If you send more than one document block, put the field on every one of them. Enabling it on only some makes the API return an error.